For organizational hierarchy, Claude has two tools available through one HR connector: `get_reporting_chain` and `search_in_hierarchy`. The same connector supplies employee tools named `get_employees`, `get_employee`, `get_employee_field_types`, `get_employee_field_values` and `employee_insights`, along with `get_current_user`, `get_entities` and `get_profile_picture`. All ten belong to Shapes MCP and appear on the Claude Marketplace listing for the Shapes plugin, which links Claude to live people data.